A nonprofit's grant-drafting tool runs on Claude, and its developer has spent three rounds making it cheaper. After a laptop restart he picks the work up in a fresh session. The next proposed change lengthens the prompt to lift accuracy, which was never the aim.

The goal had lived only in the earlier conversation. A resumed session of the `/claude-api hillclimb` workflow, the loop that edits an app and re-runs a fixed eval, can silently revert to climbing the score unless the goal is saved in its state file, `_state.json`. For cutting cost while keeping accuracy, the entry looks like this:

```json
"approve_each_round": false,
"goal": {"target": "cost_usd", "direction": "lower", "hold": ["accuracy"]}
```

Here `target` names the number to move, `direction` says which way, and `hold` lists the metric to keep within noise of the baseline. He records it as soon as the goal is agreed.